Producing an office document with Claude on the Claude API does not require writing a custom Skill. For building, editing or analyzing a slide deck, reference the `skill_id` `pptx`. Spreadsheets, data analysis and reports with charts call for `xlsx`. Writing, editing and formatting a Word document maps to `docx`, while formatted PDF documents and reports map to `pdf`. Each needs the code execution tool, since Skills run in its container. Together these are Anthropic's four pre-built Agent Skills: PowerPoint, Excel, Word and PDF.